**My Ruby web handler creates a fresh Claude Managed Agents agent for each incoming request and then opens a session on it. I figured agents were throwaway objects. Is that the normal pattern?**

It isn't. Agents in Managed Agents are persistent, so you create one once and refer to it by ID afterward. Call `client.beta.agents.create` during setup, store the ID it returns, and pass that ID to every later `client.beta.sessions.create` call. In production, `agents.create` should not run in the request path.

Your handler then only starts sessions:

```ruby
session = client.beta.sessions.create(
  agent: stored_agent_id,
  environment_id: stored_environment_id
)
```

Here `stored_agent_id` and `stored_environment_id` are values you saved earlier from `agent.id` and `environment.id`. The recommended way to do the setup step is to keep the agent definition in a version-controlled file and sync it with the `ant apply` CLI command.